The Anthropic account team is a platform's route to Google's side of Enterprise Frontier Safeguards (EFS) enrollment. For Claude Models on Google Cloud (Google managed), where EFS is in beta, the platform asks that team to have Google enroll the project that calls Claude. The team's confirmation is what allows the remaining work: turning on the `aiplatform.googleapis.com` service and enabling, in Model Garden, the models the platform will use. A 15-minute wait follows before the first request goes out.